**Why a Claude Tag API audit is only part of the picture**

The Claude Tag API is in beta (beta header `experimental-claude-tag-2026-10-21`) and is available only to Claude Enterprise organizations. It reports how Claude is configured in Slack channels and workspaces, and where each Claude Tag Bundle is attached. A Bundle is a named set of access, such as connectors and repositories. An audit that relies on the API alone is incomplete. It can overlook certain Bundle attachments, Bundles, channels and Slack Enterprise Grid workspaces, and in shared channels its answer can differ from what Claude does.

Two of these gaps concern Bundles, and they are separate problems.

The first is about attachments. The API calls a Bundle's attachments its targets, and a target is always a Slack channel or a Slack workspace. When a Bundle is attached to something else, no target represents that attachment. The organization's Slack defaults, which are the organization-wide values set in claude.ai, are one such place. A rule that covers many channels, attaching the Bundle to channels by name, is another. An auditor finds both kinds of attachment by looking in claude.ai.

The second is about the Bundles themselves. List Bundles does not return the Bundles that Claude Tag manages, for example one that Claude Tag creates for a channel. A script that walks through the listed Bundles and reads the targets of each never encounters them.

In the first case a Bundle can be visible while one of its attachments is not. In the second case the Bundle is missing from the list entirely. For other attachments, and for Grid workspaces that aren't set up, claude.ai is the place to check.